The Messages API moved from one token rate limit to two on November 20, 2024. Anthropic replaced the tokens per minute limit with an input tokens per minute limit and an output tokens per minute limit. After this Claude API update, the tokens sent to Claude and the tokens generated by Claude each had a per-minute limit.